**Q: Sessions in Claude Managed Agents take an `agent` argument, so I'm guessing agent creation mirrors that and wants everything inside an `agent` key. Correct?**

The two calls aren't symmetrical. On session creation, `agent` is a reference to an agent that already exists. On agent creation there's nothing to refer to yet, and the API is flat: `model`, `system`, `tools` and the other fields are top-level fields of the `POST /v1/agents` body.

This shape doesn't match the API:

```json
{"agent": {"name": "Changelog writer", "model": "claude-opus-5-6"}}
```

This one does:

```json
{
  "name": "Changelog writer",
  "model": "claude-opus-5-6",
  "system": "Summarize merged changes for end users."
}
```

Remove the `agent:{}` wrapper and move its contents up one level.